A platform engineer, Wei, notices that an old client library attaches a debugging header to every call. Nothing in the team's sessions uses it, and she wants it gone from requests entirely instead of merely masked.

Stripping is the right tool in the self-hosted Agent Proxy. For a header listed in `SELF_HOSTED_AGENT_PROXY_STRIP_HEADERS`, Anthropic's check gets only the header's name. The session's header is removed from every request the proxy decrypts, so neither the host nor the request hook (the optional `request` executable that can block or answer requests) receives it.

```sh
SELF_HOSTED_AGENT_PROXY_STRIP_HEADERS=X-Debug-Info
```

One exception applies: when a saved credential sets the header, the host still gets that header. Wei adds the variable to the proxy's systemd service file or pod spec and restarts the proxy. Redaction would not meet her goal, since it leaves the real value in the forwarded request.